**Q: Our product designer doesn't want model names in the settings screen, just labels like "Most capable", "Balanced" and "Fast". What Claude models sit behind those words?**

Those descriptions have settled mappings on Claude Platform. "Most capable model" means Claude Fable 5.2, `claude-fable-5-2`, and "most powerful" leads to the same ID, so the two labels need only one option. "Balanced" means Claude Sonnet 5.6, `claude-sonnet-5-6`. "Fast" means Claude Haiku 5.5, `claude-haiku-5-5`, which is also what "cheap" resolves to.

Your screen therefore needs three options:

| Label | Model ID |
|---|---|
| Most capable, most powerful | `claude-fable-5-2` |
| Balanced | `claude-sonnet-5-6` |
| Fast, cheap | `claude-haiku-5-5` |

If someone proposes an Opus model for the top label, note that the "most capable" request resolves to Fable 5.2.